**`domain_already_exists`: one code, two follow-ups**

`domain_already_exists` calls for a different reaction depending on which Claude Tag API request caused it. The code means the Bundle has another domain entry with the same `match` and `action`.

- **Add:** the existing entry has the same effect, so use it.
- **Update:** your entry wasn't modified and still allows or blocks what it did before. Delete it if the existing entry replaces it.

The Claude Tag API is a beta available to Claude Enterprise organizations only.